Site reliability engineer Noor asks colleagues for screenshots whenever the Claude desktop app misbehaves. She would rather see its signals in the monitoring collector that her team already runs.

Claude Desktop on 3P (third-party deployments) configures telemetry export over OTLP (OpenTelemetry Protocol) with managed-configuration keys in the Telemetry & updates category:

- `otlpEndpoint` ("OTLP endpoint")
- `otlpProtocol` ("OTLP protocol")
- `otlpHeaders` ("OTLP headers")
- `otlpAuthMode` ("Collector authentication")
- `otlpHeadersHelper` ("OTLP headers helper script")
- `otlpResourceAttributes` ("Resource attributes")
- `otlpDesktopLogLevel` ("Desktop telemetry export level")

`usageTags` ("Tags") sits in the same category. Noor begins with the endpoint and protocol, then handles collector authentication, headers and the export level. All eight keys also work with the Admin Console; unless a label in a key's entry says otherwise, an MDM (mobile device management) profile, the local configuration file or a bootstrap server can deliver it.